`external_key_ids` and `status` are two maps on an enabled `cmek` (customer-managed encryption key) control in the Claude API's beta Google-managed data controls for Claude on Google Cloud's Agent Platform. Both are keyed by region code. The first gives the ID of the External Key configured for each region (`ekey_...`) and omits any region without a key. The second gives each region's status, and a region that your organization is not offered may have no entry in it.

```json
"external_key_ids": {
  "us": "ekey_..."
}
```